The Files API cannot be used through the Claude for Foundation Models Swift package. That package is in beta and conforms Claude to the `LanguageModel` protocol of Apple's Foundation Models framework. It surfaces only those Messages API capabilities that the framework's provider protocol is able to express. The Files API has no representation in Apple's protocol, which places it outside what the package provides to an app.